**Rewrite each MCP tool as a Zod tool?**

*My local Model Context Protocol (MCP) server exposes a dozen tools. I'd like Claude to use them through the Anthropic TypeScript SDK, and I'm dreading redefining every one with `betaZodTool`.*

No rewriting is needed. Ask the connected MCP client for the list with `listTools()`, then convert it with the beta helper `mcpTools()`, which takes both the tools and the client. Pass the result to `anthropic.beta.messages.toolRunner()`, the method that sends the model's inputs to the right tool and passes each result back to the model.

```typescript
import { mcpTools } from "@anthropic-ai/sdk/helpers/beta/mcp";

const { tools } = await mcpClient.listTools();
const finalMessage = await anthropic.beta.messages.toolRunner({
  model: "claude-opus-5-6",
  max_tokens: 1024,
  messages: [{ role: "user", content: "Use the available tools" }],
  tools: mcpTools(tools, mcpClient)
});
console.log(finalMessage.content);
```